**Q: What's actually in an audit event when a Claude Code server-managed setting gets changed? Just a timestamp and a name?**

An audit event for a change to server-managed settings (the Claude Code policy that Team and Enterprise organizations configure centrally in the claude.ai console) records three kinds of information:

- the type of action that was performed
- the account and the device that performed it
- references to the previous value and the new value

That lets you work out who acted, from which machine, and what the setting moved from and to. The events are available through the compliance API or audit log export, and your Anthropic account team is the contact for access.